Before recommending a video add-on to her colleagues, a university communications officer wants to know whether it covers the chores her team repeats on every faculty interview: on-screen text, voice clean-up, cutaway shots and keeping the speaker well placed in the picture.

She can check the tool list for AI Producer by OpusClip, a connector in the Claude marketplace for creating editable talking-head videos in chat. Among the tools it lists are these six:

```
build_captions
enhance_voice
find_broll
frame_speaker
get_transcript
get_editing_preset
```

Going by the names, `build_captions` matches her on-screen text, `enhance_voice` the voice work, `find_broll` the cutaway footage known as B-roll, and `frame_speaker` the framing. The names `get_transcript` and `get_editing_preset` point to fetching a transcript and an editing preset. The marketplace listing gives the tool names without parameters or descriptions.